**I'm new to this. The example mail config for self-hosted Claude Managed Agents lists no port at all. What does the server connect to, and how would I change it?**

It connects to port `587`, the default for `mail.port`. That setting, whose environment variable is `CMA_MAIL__PORT`, is the port of the SMTP server that sends your risk detection alerts. When your mail server listens on 587, you can omit it. Written out explicitly, the default looks like this:

```yaml
mail:
  host: smtp.example.com
  port: 587
  from: cma-server@example.com
  recipients:
    - alerts@example.com
```

To use another port, change that number, and make sure that your server can reach the SMTP server directly on it. The port must offer STARTTLS, and `465` stops the server from starting.